**Do mobile devices getting credentials through Apple App Attest count as API key creation?**

*I've been watching `platform_api_key_created` in the Compliance API, expecting our attested devices to appear there.*

Watch a different type for that. When an attested mobile device attempts to exchange an Apple App Attest assertion for Anthropic API credentials, the activity feed at `GET /v1/compliance/activities` records `platform_app_attest_authentication`. The event describes an attempt at the exchange.

`platform_api_key_created` means that an API key was created, and `platform_api_key_updated` means that one was updated. If you want App Attest attempts and key changes in a single list, pass all three values:

```
GET /v1/compliance/activities?activity_types[]=platform_app_attest_authentication&activity_types[]=platform_api_key_created&activity_types[]=platform_api_key_updated
```